Developers who want to see Anthropic's Claude working inside a Zoom integration have two official Zoom samples to read, per the repository list in the partner-built Zoom plugin from Anthropic's `knowledge-work-plugins` repository. To put Claude in Zoom Team Chat, the sample is `zoom-chatbot-claude-sample`. To build a meeting bot that pairs Recall.ai with Claude, the sample is `meetingbot-recall-sample`, which the list places in its Zoom Apps SDK table rather than with the Team Chat bots.